About 555k words, or 2.5M Unicode characters, is the amount of text that fills 1M tokens on the current tokenizer introduced with Claude Opus 4.7. One million tokens is also the size of the Claude Mythos 5.1 context window, so a 400k-word manuscript should fit by this estimate. The figure of about 750k words per 1M tokens applies to models earlier than Claude Opus 4.7, and a 200k-token span is quoted as roughly 150k words.